`&http.Client{}`, handed to the Anthropic Go SDK through `option.WithHTTPClient()`, is half of what it takes to wait more than 10 minutes for response headers. The SDK's default HTTP client gives up on headers after at most 10 minutes per attempt, on every request to the Claude API, and a request timeout leaves that ceiling in place. The other half is the timeout itself, so both options appear together:

```go
client := anthropic.NewClient(
	option.WithRequestTimeout(25*time.Minute),
	option.WithHTTPClient(&http.Client{}),
)
```